AI certification programs are an option that Anthropic's Enterprise AI Transformation Guide suggests for validating competency while encouraging continued growth. The guide advises designing multi-level credentials that run from foundational literacy through advanced practitioner status. It attaches a condition: proficiency must be demonstrated through real-world assessments. Multiple-choice tests are rejected, since the guide says that they "prove nothing."